**I use axios for Zoom API calls. Do I need to add a console.log around every single call to see what's being sent?**

No. For debugging, the testing guide in the Zoom plugin (a partner-built Claude plugin in Anthropic's knowledge-work-plugins repository) suggests logging all requests with axios interceptors, functions registered once that run on requests and responses. The request side looks like this:

```javascript
axios.interceptors.request.use(config => {
  console.log(`-> ${config.method.toUpperCase()} ${config.url}`);
  return config;
});
```

It prints the HTTP method in uppercase and the URL, then returns the config. For the return trip, `axios.interceptors.response.use` takes a handler that logs each response's status and URL and returns the response:

```javascript
response => {
  console.log(`<- ${response.status} ${response.config.url}`);
  return response;
}
```